`client.organization.invites.list()` and `client.organization.invites.delete()` manage existing organization invites through the Claude Admin API in the Python SDK. The list method is not limited to outstanding invitations: it returns pending, accepted, and expired invites, with `limit` as the page size. The delete method takes an invite ID, which begins with `invite_`, and deletes that invite.

```python
client = anthropic.Anthropic()

invites = client.organization.invites.list(limit=10)
for invite in invites:
    print(f"{invite.id}: {invite.email} ({invite.status})")

deleted_invite = client.organization.invites.delete("invite_015gWxHNr6h6TdRPZTmuCGnn")
```